**Q: Claude Code installed through apk. Full uninstall steps?**

An apk installation of Claude Code has three things to remove: the package, the repository line, and the key.

```sh
apk del claude-code
sed -i '\|downloads.claude.ai/claude-code/apk|d' /etc/apk/repositories
rm /etc/apk/keys/claude-code.rsa.pub
```

The first command removes the `claude-code` package. The `sed` command edits `/etc/apk/repositories` in place and deletes the line containing `downloads.claude.ai/claude-code/apk`. The last command deletes the key file `/etc/apk/keys/claude-code.rsa.pub`.

Running only `apk del claude-code` leaves the repository configuration behind, so run all three. If `claude` still starts afterward, you likely have a second installation or a leftover shell alias from an older installer.